**Q: What does a tool definition look like in the MCP TypeScript SDK? I want typed arguments with limits and a default.**

Call `server.registerTool` with three arguments: the tool's name, an object holding `description`, `inputSchema` and `annotations`, and an async handler. This example comes from the `build-mcp-server` skill's scaffold in the mcp-server-dev plugin:

```typescript
server.registerTool(
  "search_items",
  {
    description: "Search items by keyword. Returns up to `limit` matches ranked by relevance.",
    inputSchema: {
      query: z.string().describe("Search keywords"),
      limit: z.number().int().min(1).max(50).default(10),
    },
    annotations: { readOnlyHint: true },
  },
  async ({ query, limit }, extra) => {
    const results = await upstreamApi.search(query, limit);
    return {
      content: [{ type: "text", text: JSON.stringify(results, null, 2) }],
    };
  },
);
```

`inputSchema` is an object of zod fields, so `limit` is an integer from 1 to 50 that defaults to 10. A read-only tool sets `readOnlyHint: true`. The handler returns a `content` array containing a text item.